Sending the acknowledgment does not end a webhook-woken worker's job in a self-hosted Claude Managed Agents environment. Queued sessions are still being serviced in the background, which leads to two precautions. First, the process must not exit until that queue-emptying work is complete. Second, a Python framework might garbage-collect a task that nothing refers to, and where that is possible the code should store the object that `asyncio.create_task(drain())` returns. Here `drain()` is the coroutine that iterates the work poller and awaits `handle_item()` for each claimed item.